`--transform-error error.message --raw-output` cuts an `ant` CLI error body down to its message. The first flag selects the `error.message` field, and the second removes the quotes. This example requests an agent ID that belongs to no agent, so the Claude API returns an error:

```bash
ant beta:agents retrieve --agent-id agent_011CZZVDfwpymJkThABEftc3 \
  --transform-error error.message --raw-output
```

The status line still appears above the message:

```text
GET "https://api.anthropic.com/v1/agents/agent_011CZZVDfwpymJkThABEftc3": 404 Not Found
Agent not found.
```